**`claude --resume` on the SSH host**

`claude --resume`, run in a terminal on the host, is how users resume a session when `/resume` isn't offered in a Claude Desktop SSH remote session because of how the device routes requests:

```bash
claude --resume
```

The `/resume` command in the slash menu depends on the device sending requests straight to Amazon Bedrock. On a device that doesn't, the command is missing, and the terminal command on the host takes its place.